**Q: I assumed that once I add the PowerPoint (By Anthropic) extension, Claude gets into PowerPoint right away without asking me anything. Is that right?**

No, there is a permission step first. According to its Claude marketplace listing, the PowerPoint (By Anthropic) extension requires your explicit permission through macOS security prompts before it accesses Microsoft PowerPoint. The extension controls PowerPoint by means of macOS AppleScript automation, the scripting mechanism named in its tagline, "Control Microsoft PowerPoint with AppleScript automation." Adding the extension to Claude is therefore separate from granting access: macOS shows you its security prompts, and you have to approve them before the extension can create presentations, manage slides or edit content in PowerPoint.